**Q: Cowork gave me correcting journal entries and they check out. Do I have to retype them into my accounting software?**

Retyping isn't necessary. Once you have reviewed the entries from your reconciliation in Claude Cowork, continue the same conversation and ask Claude to export them as a CSV file, which you can import into your accounting system. A follow-up prompt such as this one does it:

```
These entries look correct. Please export them as a CSV file I can import.
```

Files that Claude creates show up in the Outputs panel of the Cowork sidebar as they are generated.